OpenTelemetry spans from the Anthropic Go SDK client started carrying the refusal category in version 2.22.0 of anthropic-sdk-go, released on 2026-12-14. The addition was a client feature of the SDK, and it lets a Go program's OpenTelemetry spans show which category a refusal was given.